In-house legal teams at companies like LG, Dropbox, and eBay, along with law firms, are among the 5,000 customers in 80 countries that one legal AI company has gained since its 2022 launch, according to an Anthropic case study. Its product often collects a contract from email, Slack, or Salesforce, marks the risks, and prepares redlines before any lawyer has looked at the file. Drafting and review happen in Microsoft Word, where agents built on Claude also check the terms against the market. The company is Spellbook.